A failed sign-in attempt during one of Claude's browser tasks does not leave the credential sitting in the form, because 1Password wipes the filled values before it hands control back. Each fill is also followed by a 1Password check that nothing from the credentials was exposed on the page. Both behaviors are part of 1Password for Claude, a beta on paid plans that requires Claude Desktop on macOS and Claude in Chrome.